**Q: Many Claude Desktop on 3P keys have "Admin Console" written next to them. Does that mean I can only set them in the Admin Console?**

No, the badge adds an option and takes nothing away. In the configuration reference for Claude Desktop on 3P (third-party), a badge marks another kind of deployment that the key also works with. A key with the Admin Console badge, such as `inferenceGatewayBaseUrl`, can still be set in an MDM (mobile device management) profile or the local configuration file, or be returned from a bootstrap server, unless a label in its entry says otherwise. Most keys in the Connection category have this badge. A few, including `egressProxyUrl` and `inferenceGatewayApiKey`, have none.